Suppose you edit a single script in a custom Agent Skill's `financial_skill/` folder and upload only that script as the update. The other files from the prior version would not come along, because the Claude Skills API doesn't carry omitted files forward. The whole bundle, including `SKILL.md` and every unchanged resource, has to be sent again. This follows from how custom Skill versioning works: every version is a full snapshot and never a set of differences.